**New here. Can I jot down something in KoalaFix just for myself, without it landing in front of the whole team?**

You can. The `save` tool in KoalaFix, the shared memory connector for software teams, keeps a private note that only you can see. One caveat matters: a full export of your organisation includes that note, so it is not left out of such an export. If you later decide the team should have it, the `share` tool copies one of your private notes to the team. That copy is made when you ask for it.